Recognizing uncertainty, understanding context and reasoning transparently were the three capabilities that the nonprofit FutureHouse regarded as essential for scientific applications and gave as its reasons for choosing Claude, with Claude 3.7 being the version mentioned in Anthropic's case study. The choice followed a comparison of numerous AI models, which FutureHouse ran on its own benchmark evaluation, LAB-Bench.